**The `fetch` container**

`fetch` is the container in a self-hosted Claude Managed Agents sandbox pod that proves the pod's identity to the dispatcher (`cma-dispatcher`) and receives the work secret, the credential that embeds a short-lived session token. On the upstream Agent Sandbox controller, where the sandbox comes from a warm pool, `fetch` presents a Kubernetes service-account token scoped to the dispatcher. The GKE add-on is the exception: there the container uses a nonce, a random value made for that sandbox alone.